**PD 57AC as described in deposition-prep**

PD 57AC, according to the deposition-prep skill in Anthropic's litigation-legal plugin, applies when a user whose jurisdiction includes England & Wales asks for a trial witness statement for the Business & Property Courts, or for any CPR-governed proceeding. The skill lists what such a statement requires. It must be in the witness's own words and must not contain argument. It must identify the documents the witness used to refresh their memory. It must also carry the required confirmation of compliance and the legal representative's certificate.